Lokalise, a localization platform, found it straightforward to integrate Claude into its existing tools, thanks to Anthropic's clear documentation and stable API performance, according to its case study on claude.com. CMO Etgar Bonar noted, “Claude integrated seamlessly with our existing model infrastructure, requiring minimal adaptation and allowing us to rapidly deploy and iterate.” As a result, Lokalise quickly set up an A/B test framework, evaluated results across numerous language pairs and began deployment without major backend rework.